**Editing Claude Code skills without a restart**

Someone writing or changing a skill under `.claude/skills` or `~/.claude/skills` does not need to restart the Claude Code session to use it, because the change takes effect right away. By default, skills from `/skills/` directories also show up in the slash command menu, unless their frontmatter contains `user-invocable: false`. The first behavior is called automatic skill hot-reload, and both arrived with Claude Code 2.1.0.